The fallback credit redemption error is a 400 whose message includes `cannot be redeemed from a sandbox with restricted network access; retry without it`. It answers Messages API requests that try to redeem a fallback credit from code in a `limited` cloud sandbox of Claude Managed Agents (beta). Moving the call out of the sandbox fixes it. A second option exists for this error: send the request again with the credit left off. Claude Code and the Claude Agent SDK perform that second attempt automatically.